# Briefing for schedulers: exceptions and drafted moves

Schedulers at a plant running Anthropic's Claude for Manufacturing plugin receive proposals from the `daily-production-report` skill, which writes the morning production report.

**What counts as an exception.** The skill looks for late jobs, machines down, material shortages and quality holds. Every exception is stated with its impact on a commitment, since one with no stated consequence is not actionable. The commitment is read through the work order's `sales_order` field. Where the data holds no link between work order and sales order, the report says once, with the count affected, "commitment impact not traceable: no work order to sales order link in the ERP". Claude is told never to infer the order from part and customer.

**How breakdowns arrive.** Downtime records produced by the `breakdown-diagnosis` skill are appended to both the downtime log and the exceptions, without any transformation step. Their contract sets how they read. An outage still in progress has a null duration, not zero. A safety flag leads with its `safety_reason`. An advisory cause is attributed as proposed rather than established, with its `technician_step` shown beside it, as in *"proposed; technician step skipped"*.

**What the proposal contains.** For each significant exception, the report names a specific reschedule or changeover move, what that move displaces, what still misses its date, and what was checked versus not checked. The move is a draft for the scheduler and is never applied.

**How far it reaches.** The file `reference/reschedule-scope.md`, which Claude reads before proposing anything, describes a hard scope line: one or two traced moves, never a re-optimised day. The stated reason is that "a plausible-looking schedule that quietly violates constraints is worse than no proposal at all."